Contact Manager for GoHighLevel is a plugin listed in the Claude marketplace. Its maker is MakeBox AI, and its listing shows the developer tier Verified. That label describes the developer: Verified plugins come from developers whose identity Anthropic has verified. The plugin's stated job is to keep GoHighLevel contacts clean and easy to use from the chat.